`ArchiveSession`, `DeleteSession`, `UpdateSession` and `CreateSession` together account for every write route under `/v1/sessions` on Claude Platform on AWS. An AWS IAM policy that is meant to block session writes has to deny all four of these actions, which live in the `aws-external-anthropic` namespace. One exception survives such a policy: if the principal holds the `ProcessEnvironmentWork` action, it is still able to stop a session that runs in a self-hosted environment.